**Q: I was planning to rank my miniproteins by predicted stability from binder-gauntlet. That's what B6 is for, surely?**

It is not. The binder-gauntlet skill in Anthropic's anthropics/life-sciences repository calls item B6 a sanity check, not a ranking, because de novo miniproteins are typically hyperstable (melting temperature Tm > 70–90 °C). Its stability proxies are monomer pLDDT (predictor confidence for the binder alone), design-vs-refold RMSD, inverse-folding or language-model log-likelihood, and helix capping/buried polar sanity.

The neighbouring item, B7, is designability. It measures sequence recovery of the designed backbone by an inverse-folding model, one that proposes sequences for a given backbone, and how many alternative sequences refold to that backbone.